**Readiness checklist before you create federation resources in the Claude Console**

Workload Identity Federation lets a workload trade a JWT signed by your identity provider for a short-lived Anthropic access token. Work through these items in order, since a "no" early in the list makes the later ones moot.

1. **The workload calls the Claude API directly.** Calls to Claude through a cloud platform's own endpoint use that platform's credentials instead. Claude Models on Google Cloud (Anthropic managed), for example, uses Google Cloud credentials.
2. **You hold the admin role** in your Anthropic organization.
3. **Your provider supports OpenID Connect (OIDC), and Anthropic can get its keys.** The JWKS is the set of public keys that Anthropic uses to verify JWT signatures. You need a reachable JWKS endpoint or, for an air-gapped cluster, a JWKS document that you can paste.
4. **The workload itself can obtain an identity token** from that provider.
5. **You have picked a way to create the resources.** Three are required: a federation issuer (the registered provider), a service account (the non-human identity that the token acts as), and a federation rule (the binding between them). The **Connect workload** wizard, on the Workload identity page at `platform.claude.com/keys/workload-identity`, creates all three in one guided flow and then verifies the connection end to end. The Admin API manages the same resources programmatically.
6. **You plan to dry-run the issuer.** The wizard's **Verify issuer** step is optional and runs before anything is created. It confirms that Anthropic can fetch and parse the JWKS from the URLs you entered, so a mistyped or unreachable URL shows up early.